Before upgrading a museum audio-guide chatbot to Claude Sonnet 5.5, its developer hears that newer models reject old reasoning in some conversations and wonders whether the code needs rework.

The behavior is preserved thinking: on Claude Sonnet 5.5, the Claude API checks each replayed `thinking` block against the system prompt, tool set and messages that preceded it. One question decides whether migration is needed. Does the harness (the code that builds each request) change earlier turns, the system prompt or the tool list, directly or indirectly? Indirect changes include a URL's bytes, an unpinned MCP tool list and a proxy.

The audio guide sends a fixed prompt and fixed tools straight to the API and only adds new text messages, so it has nothing to migrate. Retries, `cache_control` markers and reordering the `tools` array don't count as edits either.